**I'm building a little admin screen that shows Workspace members from the Claude API, and I want a "Previous" button. I assumed paging only went forward, so do I have to cache every earlier page myself?**

You don't have to, because the endpoint can page backward. List Workspace Members (`GET /v1/organizations/workspaces/{workspace_id}/members`, one of the Claude API's beta organization endpoints) takes an optional string query parameter named `before_id`. You give it the ID of an object to serve as a pagination cursor, a position marker in the list, and the endpoint answers with the page of results that sits immediately before that object. The `first_id` of the page on screen works as that cursor:

```bash
curl "https://api.anthropic.com/v1/organizations/workspaces/$WORKSPACE_ID/members?before_id=$FIRST_ID" \
    -H 'anthropic-version: 2026-10-21' \
    -H "Authorization: Bearer $ANTHROPIC_API_KEY"
```